**I've been quitting and relaunching Claude Code after every color tweak to my theme JSON. That's required, isn't it?**

It isn't required. Claude Code watches the `~/.claude/themes/` directory and reloads whenever a theme file there is added or changed. An edit you save in your editor applies to the session that is already running, so you can keep Claude Code open and adjust colors without relaunching.

One exception may be behind the habit. If the first theme file you create doesn't appear in the `/theme` list, restart Claude Code once. Should a particular edit seem to have no effect, check its token name and color value, since Claude Code ignores unknown tokens and invalid colors.